ZDR, short for Zero Data Retention, is currently unavailable for Claude Managed Agents (beta) because sessions are stateful resources whose transcripts persist until deleted. A single exception exists: self-hosted Claude Managed Agents under Legacy ZDR. In that arrangement the whole Managed Agents service runs on your own infrastructure, and you are the one storing the conversation history, sandbox state and outputs.